Cost-reduction work on the Claude API acts on a few token quantities: input that was not cached, input read from the prompt cache, input written to it, and output. An organization's usage report names them `uncached_input_tokens`, `cache_read_input_tokens`, `cache_creation.ephemeral_5m_input_tokens`, `cache_creation.ephemeral_1h_input_tokens` and `output_tokens`. Every row carries this split when it comes from the following Usage and Cost Analytics API endpoint:

```
GET /v1/organizations/analytics/usage
```